**Asset, action, and counterparty queries in tres-erp-rule-suggestions**

For its transaction profile, the `tres-erp-rule-suggestions` skill in the TRES Finance plugin for Claude Code groups `subTransaction` counts in several ways. Asset classes are grouped by `asset.assetClass.name` and `asset.assetClass.verificationStatus` with a limit of 500. Financial actions are grouped by `type` with a limit of 50. Top counterparties take two separate queries, one by `sender` and one by `recipient`, each limited to 30:

```graphql
query {
  subTransaction(groupBy: ["sender"], aggregations: [{field: id, function: COUNT, alias: "count"}], aggregationLimit: 30)
  { groupedAggregations { groupKey results { alias value } } }
}
```